An agent that needs to turn a spoken script into a talking-avatar or UGC-style promo video with `@quickdesign/cli`, the QuickDesign command-line interface, has one designated method to follow, whether the finished video is short or long. That method is the UGC video pipeline, which calls itself canonical and official. It lives at `pipelines/ugc-video.md` inside the QuickDesign skill in the anthropics/claude-plugins-community repository.